"Culture fit" is not a criterion, according to the rubric reference of the hiring-screener skill in Anthropic's Small Business plugin. The reference describes it as the place unexamined preference hides and says it will not survive being read aloud. In its place goes whatever the business owner actually means, stated as behavior. The example given is "Has worked in a small team without a dispatcher, self-directed on route."